**Format mismatch in a Claude Code gateway**

A format mismatch is the common failure mode when Claude Code runs through an LLM gateway. It happens when the API format Claude Code sends to the gateway differs from the format accepted by the upstream provider, the service behind the gateway that receives the forwarded requests. The format the Claude Code client speaks (Anthropic Messages, Amazon Bedrock InvokeModel, or Google Cloud's Agent Platform rawPredict) decides what arrives at the gateway. Translating between that format and what the upstream accepts is the gateway's responsibility.